**dd-checklist skill (private-equity plugin)**

The dd-checklist skill belongs to the private-equity vertical plugin in Anthropic's GitHub repository anthropics/financial-services, at `plugins/vertical-plugins/private-equity/skills/dd-checklist/SKILL.md`. Its job is to generate and track due diligence checklists that are tailored to the target company's sector, the deal type and the deal's complexity. The checklists span all major diligence workstreams and come with request lists, status tracking and red flag escalation.